**Q: How much background do I write when documenting something like our auth setup in CLAUDE.md?**

Very little. The update guidelines of the claude-md-improver skill, in Anthropic's CLAUDE.md Management plugin, list verbose explanations among the things not to add and prefer a concise line. Their bad example is a paragraph that says the authentication system uses JWT tokens and then explains that JSON Web Tokens are an open standard (RFC 7519) for securely transmitting information between parties as a JSON object. The good example replaces that paragraph with one line:

```markdown
Auth: JWT with HS256, tokens in `Authorization: Bearer <token>` header.
```

That line keeps the project's own details, the HS256 algorithm and the header that carries tokens, and drops the general tutorial.